**How to rotate an OAuth token in a Managed Agents vault (Python)**

This procedure replaces the tokens on an `mcp_oauth` credential, the vault credential type that holds an OAuth access token for an MCP server. Vaults are part of Claude Managed Agents, which is in beta under the `managed-agents-2026-04-01` header.

1. Obtain the new access token and refresh token from the service.
2. Call `update` with the credential ID as the first argument and the ID of the vault that holds it as `vault_id`:

```python
client.beta.vaults.credentials.update(
    credential.id,
    vault_id=vault.id,
    auth={
        "type": "mcp_oauth",
        "access_token": "xoxp-new-...",
        "expires_at": "2099-12-31T23:59:59Z",
        "refresh": {"refresh_token": "xoxe-1-new-..."},
    },
)
```

3. Leave running sessions alone. The platform re-resolves credentials periodically, during sessions as well as over the vault's lifecycle, so the rotated secret reaches live sessions with no restart.

The refresh token goes inside the nested `refresh` object, while `access_token` and `expires_at` sit at the top level of `auth`.

An update can change only certain things: the secret values, the `display_name`, and, for environment variable credentials alone, `injection_location`. It cannot move the credential to a different server or OAuth client. The structural fields `mcp_server_url`, `secret_name`, `token_endpoint` and `client_id` are locked once the credential exists. Changing one of them means archiving the credential and creating a new one.

Ordinary expiry is handled during re-resolution: for `mcp_oauth` credentials, an expired access token is refreshed at that point. When that refresh fails, the platform emits the webhook event `vault_credential.refresh_failed`.